# Tables, fill-in grids, cards and lists compared

Several blocks in `lesson.json`, the lesson content file of Anthropic's `k12-lesson-plan-creation` skill, can hold repeated or parallel content. They differ in what that content is and who fills it in.

| Block | Suited to |
|---|---|
| `table` without `headers` | Term/definition pairs and label/value reference rows |
| `table` or `data_table` with `headers` | True tabular data with column labels: misconceptions, scaffolds, the data set students analyze |
| `fill_table` | An organizer students write into: observation log, comparison grid, evidence collector |
| `cards` | 2–4 parallel items of roughly equal length: exit-ticket sort buckets, tier summaries |
| `list` | Long or unbalanced items, which must never go in `cards` |

Each has options that change its result. On a table, `display: "large"` sets the cells in big centered type, making a word grid that young students point to and read. On a `list`, `ordered: true` numbers a sequence such as the problem set or procedure steps, and a `label` turns it into a titled enumeration of discrete items.

The `rows` field of a `fill_table` accepts two forms. A count yields blank rows, while a list combines filled and blank ones: `[["cap","cape"], [], []]` starts with a worked row. With a labeled row such as `[["Shell", "", ""]]`, the instruction line above should tell students whether the blank takes a ✓, yes/no or a word.

When the skill renders to Word documents, further rules apply. Parallel variants, meaning per-group supports, per-phase differentiation or tiered look-fors, share one `table` with phases or features as rows, variants as columns, and about 25 words or fewer in each cell. A `paragraph` or `labeled` block stops at 3 sentences; longer text is split, bulleted or tabled. Section titles are `h2` or `h3` blocks, not bold paragraphs.